**Which Zoom credential must never reach frontend or mobile code**

Frontend and mobile clients of a Zoom Meeting SDK app must never have the signature generation secret exposed in them. That rule appears in the meeting-sdk skill of the partner-built Zoom plugin for Claude, hosted in the anthropics/knowledge-work-plugins GitHub repository, whose reference also says the signature itself should be generated server-side. The secret covered by the rule is the `.env` key named `ZOOM_SDK_SECRET`.